The `/alts-brief` skill in Anthropic's Claude for Financial Advisors plugin warns that "Lifetime figures need lifetime windows." On some platforms, columns like called-to-date, paid-in and total commitment are computed over the query window, so a trailing-12-month pull can understate called-to-date or return commitments as zero. Claude is told to pull cumulative figures with an inception-wide window and to prefer a field that stores the lifetime total. When two sources both carry a figure, Claude cross-checks them and surfaces any disagreement rather than picking one silently, and it states the window behind any windowed figure.